Archiving of a dynamic workflow run's threads is handled by the Claude Managed Agents (beta) server and leaves each thread with status `terminated`. It happens no later than the end of the run, and it can happen earlier: as soon as the thread returns its result or the run finishes with it. A thread that is still running, or waiting on your client, gets stopped by the server first. Any call from that thread still awaiting your response is then void.